Only the JSON schema is cached when Claude constrains output to one, and it stays cached for up to 24 hours counted from last use. The prompt is not stored, and neither is what Claude writes. Tools marked `strict: true` get identical treatment, since they pass through the same grammar pipeline. The zero data retention (ZDR) eligibility of structured outputs under these terms is "qualified", with restrictions applying to Covered Models.